Life scientists who have never used AI can learn by doing short exercises directly in Claude. Whether the person works at the bench, on computational problems or in a clinical setting, Claude Academy has a course written for that audience. No lesson in it runs longer than 7 minutes, the shortest take 2, and the majority are practical. That course is AI Fluency for Scientists (beta).